**An older install needs a manual pass**

Tomás builds mobile games on a laptop where Claude Code hasn't been updated in a while. He tried to erase the stored sessions for a cancelled prototype, got a list of items that couldn't be removed, and plans simply to run the command a second time.

With `claude purge`, the Claude Code command that deletes a project's local state, a rerun isn't the whole job when the failed purge ran on a version before v2.1.339. Tomás should:

1. Fix the cause or follow the instructions shown for each item under `Couldn't delete`.
2. Run the same command again, adding the project's path if he picked the project from the interactive list.
3. Manually delete any paths in the failed run's `Couldn't delete` list that are inside `~/.claude/projects/`, `~/.claude/tasks/`, `~/.claude/debug/`, or `~/.claude/file-history/`.

He should keep the list from the failed run, since the third step works from it.